Which file does "Review my helper file" refer to? The prompt gives no directory and no file name. Rewriting it as "Can you check my utils/helpers.py file for any performance issues?" identifies the location and adds what to look for. Requests that use the Claude API's text editor tool (`str_replace_based_edit_tool`) benefit from this, especially in work spanning multiple files or different directories. The practice is to state explicit file paths in the prompt.